Stderr is where the `ant` CLI sends its entire report when the Claude API returns an error. The report opens with the HTTP method, the URL and the response status, and the response body follows. The command then exits with code 1. For a request to retrieve an agent that does not exist, the opening line looks like this:

```text
GET "https://api.anthropic.com/v1/agents/agent_011CZZVDfwpymJkThABEftc3": 404 Not Found
```